## What stays on disk from downloaded console settings

When Claude Code in the terminal follows an organization's Enterprise Admin Console settings, it saves a copy of them on the developer's computer. An administrator looking through that copy won't find the connection, nor the OpenTelemetry collector's address or its headers, since Claude Code leaves those out. The copy lives in Claude Code's configuration directory, which is `~/.claude` by default.